Version 2.0.0 is the lowest release of the `anthropic` Python SDK that the range below allows, and version 3 and anything later is excluded:

```
anthropic>=2.0.0,<3
```

This requirement is pinned identically in both images of Anthropic's Modal self-hosted sandbox demo, the claude-quickstarts example that uses `modal_sandbox_webhook.py` and `sandbox_runner.py` to run managed-agent sessions in Modal Sandboxes.